Lucia's sandboxed agent does everything through one file-read tool, and she would rather not add a second tool for remote content. Her first idea is to copy each server's workflow files into a folder on connection.

SEP-2640, the Model Context Protocol (MCP) Skills Extension (created 2026-04-23, status Final), offers an option in its host guidelines that keeps the single tool but rules out the copying. A host may mount each server's `skill://` namespace, where skills (directories containing `SKILL.md`) are conventionally served, into a virtual path. Reads under that path are translated into `resources/read` calls, so no separate `read_resource` tool is needed and the model treats supporting files as local paths.

Two conditions shape the mount. Each server gets its own mount root, so the path encodes server identity. The mount resolves reads on access and MUST NOT be populated by fetching the skill's files in advance.